**Q: Someone told me Claude Sonnet 5.6 can't switch effort mid-conversation on Bedrock at all. True?**

That is only half right. Amazon Bedrock has two model lists for per-message effort, the beta in which a `system` message with empty `content` sets a new `output_config.effort`. Claude Sonnet 5.6 is absent from the three-model Amazon Bedrock list, which holds Claude Fable 5.1, Claude Mythos 5.1 and Claude Opus 5.5. It is present on Amazon Bedrock (`bedrock-runtime`), the InvokeModel API, where you send `mid-conversation-output-config-2026-07-01` in the request body's `anthropic_beta` array.

That one list is the model's only gap. Claude Sonnet 5.6 also supports per-message effort on the Claude API, Google Cloud (Anthropic managed and Google managed), Microsoft Foundry hosted on Anthropic, Microsoft Foundry hosted on Azure, and Claude Platform on AWS, all in beta.